The Hex plugin for Claude does two things for its users. First, it lets them find projects stored in Hex. Second, it lets them answer questions by working with the Hex agent. Both happen from inside Claude after the plugin has connected to the user's Hex workspace, and the marketplace listing sums them up as "Find Hex projects and answer questions with the Hex agent."